**I run the gateway that Claude Tag reaches through federated agent access. The troubleshooting steps didn't help. What should I pull from my side before escalating?**

Pull the line from your gateway's log that corresponds to the failing request. For a gateway connection, that log line is the evidence from your own systems that the Anthropic account team asks for.

Check the line before you send it, because a token itself must never be sent. If your gateway wrote the token into the log, remove it. Anthropic's own logs record why a token was refused or not issued, and the time and connection name locate the entry. Send the line with your organization name, the channel, the request time with its time zone, and the error text Claude reported, including the HTTP status.